**So, I run a small shop and have product photos stored through Claude's Files API, mostly WebP with some JPEGs. I'd love Claude to look at one. Does it go in a `document` block like my PDFs?**

Photos take the `image` content block. The `document` block is for PDFs and plain text. An `image` block handles JPEG, PNG, GIF and WebP files for image analysis and visual tasks, so both of your formats qualify.

The structure will look familiar from your PDFs. The block's `type` is `image`, and a `source` object of type `file` carries the `file_id`, which is the `id` you received when uploading:

```json
{
  "type": "image",
  "source": {
    "type": "file",
    "file_id": "file_011CPMxVD3fHLUhvTqtsQA5w"
  }
}
```

Place it in the user message's `content` array in your Messages API request. Images are supported on all current Claude models.